A company runs two agents, a web-browsing price researcher and a slow, thorough codebase auditor, and wonders whether one early reminder to seek advice suits both. Each uses the advisor tool (beta, Claude Messages API, header `advisor-tool-2026-03-01`), which lets an executor model consult a stronger advisor model.

Anthropic tested such a reminder, called a nudge, at turn 2, and results varied by workload. Where the first advisor call normally came at turn 7 or later, the nudge correlated with a 3 to 4 percentage-point drop in task performance. On a browse workload with a baseline call rate of 86 percent, it raised advisor use at no cost to task performance.

The company should measure each agent's first-call timing separately. If the auditor reliably first calls at turn 7, its loop should set `NUDGE_TURN`, the assistant turn that the reminder precedes, greater than 7 instead of the default 2.